**Design note: why scientists build a workspace, an agent and a benchmark**

Learners in the Claude Academy course AI Fluency for Scientists (beta) construct three things, and each one addresses a limitation in everyday AI use.

The workspace is a place where Claude already knows the scientist's research, which removes the need to keep explaining it.

The agent answers a limit of chat. Because a person in a chat steers every step, the time savings last only as long as that person is there. The course's section "Learn to work agentically" teaches handing over a complete workflow instead. It yields a tested skill, which performs part of the scientist's work the way the scientist would, and an agent that looks for new papers in the field and reports weekly.

The benchmark answers a limit of public evaluations. Models are released frequently, yet their published scores tell a scientist little about performance on that scientist's own tasks. A set of five tasks chosen from one's own work gives a repeatable measure, so that a few minutes are enough to tell whether a new model is better.

Checking runs through the course's stated learning goals as well. One goal pairs delegation with verification: hand off a whole workflow, then test whether the result can be trusted. A second is to ask for answers that show their code, assumptions and sources, so that they can be checked. A third concerns data, and teaches how to get help with the analysis of sensitive data without sharing that data.